To get a month's top-line revenue from a QuickBooks Profit and Loss report, the month-end-prep skill in Anthropic's small-business plugin reads `TotalRevenue`. Revenue less the cost of goods sold (COGS) is in `GrossProfit`, the operating expenses subtotal is in `TotalExpenses`, and the bottom line is in `NetIncome`. For the margin, the skill has Claude calculate GrossProfit / TotalRevenue, and the result is `GrossProfitMargin`. Later steps of the skill draw on these five values.